Three tweaks each shortened the wait on a subtitle-cleanup tool that calls the Claude API, and its developer added the three savings together to promise the editors a total. The combined build missed that figure.

Latency effects don't simply add. The method for several changes has two stages. First, test each change alone against the current setup, in the same run and on the same tasks. Then take only the ones that helped and test them together, so the combined number is measured and not calculated. Quality is checked on the project's eval, the task set that scores the output, before anything counts as a win.

When many levers compete, or when the choice of model and the effort setting are in play, a search over configurations is the better fit than this two-stage routine.